`mcp_egress_blocked_error` is a `paused_reason.error.type` value on a Claude Managed Agents deployment, the beta API object that sets an agent up to run autonomously in an environment. It signals that the deployment's agent uses an MCP (Model Context Protocol) server whose host is blocked by the network policy of the environment. Like other error reasons, it is recorded when a scheduled fire produces a failed run that auto-pauses the deployment.

```json
"paused_reason": {
  "type": "error",
  "error": { "type": "mcp_egress_blocked_error" }
}
```